Reviewing her email agent's suggestions, a support tooling engineer named Nadia finds three flaws. One button points at the wrong operation, another lacks a needed value, and a third gives no explanation of what it will do.

The guidelines in the Actions Specification (v2) of the Claude Agent SDK email-agent demo, added to the agent's system prompt, cover each flaw. They apply to an action instance, a template that the agent fills in for one-click execution:

- **Use Correct Template**: match the template to the specific operation needed.
- **Validate Parameters**: provide every parameter that the template's schema requires.
- **Provide Rich Context**: include a description with full details of what the action does.

If a template's `parameterSchema` has `required: ["recipient"]`, the instance's `params` must contain `recipient`. A sample description reads "Invoice #2024-001 ($5,000) is 15 days past due".